A spinner beside "Searching the web" never stops in a meal-kit assistant for iPhone, though the answer clearly arrived. It happens on turns where Claude both searches online and checks the pantry list through the app's own function.

The app uses Claude for Foundation Models, the beta Swift package for Apple's Foundation Models framework on the OS 27 betas. Web search is a server tool, run on Anthropic's infrastructure, and the pantry check is a client-side tool, run on the device. When the model calls both kinds in one turn, the server tool's result can arrive in a later response. The per-segment method `claudeServerToolActivity(for:)` on the `Transcript.Response` entry then returns the call with no `outcome`, which is the value the spinner waits on.

Read `session.transcript.claudeServerToolActivities` instead. In this case, only that conversation-wide list pairs the call with its result.